# Anatomy of a competitive brief: summary and competitor profiles

A brief written with the competitive-brief skill, from the Marketing plugin in Anthropic's knowledge-work-plugins repository, has a fixed structure. Its first two parts are described here.

## Part 1: Executive summary

The summary sketches the competitive landscape in 2-3 sentences. A key takeaway then identifies the biggest opportunity and the biggest threat for the user.

## Part 2: Competitor profiles

Every competitor receives a profile with six headings.

1. **Company overview.** This gives a one-sentence positioning of what the company does, its target audience, size or stage indicators (funding, and employee count if available), and key recent developments.
2. **Messaging analysis.** Five items are recorded: the primary tagline or headline, the core value proposition, 3-5 key messaging themes, a characterization of tone and voice, and the way the company describes the problem it solves.
3. **Product/solution positioning.** The profile notes how the company categorizes its product, which features it emphasizes, the differentiators it claims, and its pricing approach when that is publicly available.
4. **Content strategy.** Entries cover blog frequency and topics, content types produced (ebooks, webinars, case studies, tools), social media presence and engagement approach, thought leadership themes, and SEO observations about the terms the company appears to target.
5. **Strengths.** These are what the competitor does well, where its messaging resonates, and its competitive advantages.
6. **Weaknesses.** These are gaps in messaging or positioning, areas of vulnerability, and themes of customer complaint or criticism taken from reviews.